**Telling the two search citations apart in the Claude Messages API**

Citations on a response's `text` block can refer to search results as well as to documents, and the Claude Messages API has two shapes for this. Both include `cited_text` and a `title` that may be null. One shape adds a `source` string, a `search_result_index`, and a block range given by `start_block_index` and `end_block_index`; its `type` is `search_result_location`. The other adds a `url` and an `encrypted_index` and limits the title to a maximum of 512 characters; its `type` is `web_search_result_location`.